**The KEYWORDS comment**

A `KEYWORDS:` line inside an HTML comment is a suggestion from the marketplace guide in plugin-dev's command-development skill (anthropics/claude-plugins-official). The author of a Claude Code slash command lists searchable terms in the command file, with the aim of helping users discover it when they search the marketplace for related functionality.

```markdown
<!--
KEYWORDS: security, code-review, quality, validation, audit

These keywords help users discover this command when searching
for related functionality in the marketplace.
-->
```